`mcp__claude_ai_Apollo_MCP__apollo_mixed_people_api_search` is the people search tool that the Apollo plugin's enrich-lead skill tells Claude to call first when the user's input is ambiguous. The skill's example of such input is just "CEO of Figma", which gives a title and a company but no name. Claude is to apply relevant title and domain filters to identify the person, and only then proceed to enrichment.